**A conversation about responsiveness in an Agent SDK desktop host**

Two engineers were planning a desktop app on the Claude Agent SDK for TypeScript.

"Users pick a project folder only after the window opens," the first said. "Can we start anything before that?"

The second pointed to `prewarm()` and `SpareProcess.claim()`, which arrived in version 0.3.282. "We launch a Claude Code process while the session is still unknown, and bind it to the folder and its per-session options afterwards. Both are alpha. Also, 0.3.349 changed `prewarm()` to copy the options a session is sent, so editing those objects later has no effect."

"And the interactive views that MCP Apps tools provide?"

"Version 0.3.280 covered that in two parts. Tool entries from `mcpServerStatus()` gained `_meta`, which carries the MCP Apps `ui` metadata, and that is how we locate the `ui://` resource. Then `readMcpResource()` reads it from an MCP server that Claude Code connected. That function is alpha as well."

The first engineer had one more concern: users would want to ask about progress during a long turn.

"Use `askSideQuestion()`," came the reply. "Since 0.3.280, asking while a turn is running lets it see that turn's prompt, replies and finished tool results so far. Earlier it only had the last completed turn to go on."

They recorded `prewarm()`, `SpareProcess.claim()` and `readMcpResource()` in the plan as alpha dependencies, and set the minimum SDK version at 0.3.282 to cover all three features.